# Design note: what a row means in the Claude Enterprise per-user cost report

The shape of a response from `GET /v1/organizations/analytics/user_cost_report` depends on the parameters sent. This is the legacy per-user cost endpoint, available on Claude Enterprise plans to API keys with the `read:analytics` scope. Anyone storing its rows needs to know what one row stands for.

**The base case.** With neither `group_by[]` nor `bucket_width`, there is one row per user, aggregated over the whole requested range. Both `starting_at` and `ending_at` are rounded down to the hour in this mode, so a range ending at 14:50 stops at 14:00.

**Splitting by dimension.** `group_by[]` breaks a user's row out by the named dimensions and accepts the same values as the bucketed `/cost_report` endpoint. Regarding page size, the dimensions behave in two ways:

- `product`, `model`, `context_window`, `inference_geo` and `speed` count toward `limit`. Grouping by `model` uses one slot for each model row, so a page may cover fewer distinct users than `limit`.
- `cost_type` and `token_type` do not count, so `data` can be longer than `limit`.

**The two uncounted dimensions.**

| Grouping | Rows returned |
|---|---|
| `cost_type` | One per cost component: tokens, web search, code execution |
| `token_type` | One per token type, each with `cost_type: "tokens"` |
| Both | The per-token-type rows plus the web-search and code-execution rows |

**Consequences for a consumer.** The user ID alone is a unique key only in the base case, so grouped data needs the dimension values in its key. Buffers should not be sized from `limit` (1–1000, default 20) when `cost_type` or `token_type` is requested. Ranking follows `order_by` (`amount` by default, or `list_amount`) in the `order` direction (`desc` by default, or `asc`).